Matching names are required between a Claude Managed Agents agent and the Go code that implements its custom tools: whatever the tool is called on the agent, the Go-side tool has to be called the same. Build the Go-side tool with `toolrunner.NewBetaToolFromJSONSchema`, which gives you an `anthropic.BetaTool`, and list it for the session tool runner that `client.Beta.Sessions.Events.NewToolRunner` creates to run allowed calls and send their results.

```go
// runTests was created with toolrunner.NewBetaToolFromJSONSchema
runner := client.Beta.Sessions.Events.NewToolRunner(runCtx, session.ID, anthropic.SessionToolRunnerOptions{
    Tools: []anthropic.BetaTool{runTests},
})
```